A sales team copies figures by hand from their work apps into a tracker they made with Claude, then copies updates back. They'd like the tracker, a Claude artifact, to do this directly. The setting that permits it is Enable artifact connectors, which lets users on Claude Team and Enterprise plans work with artifacts that read from and write to their connected apps.

The Owner finds it outside the Artifacts page: go to Organization settings > Capabilities, look under Visuals, and turn on Enable artifact connectors. The Owner asks whether only the sales team's one app can be approved. That option doesn't exist. The setting is on or off for the whole organization, and admins can't limit which apps artifacts can reach.